An operations analyst at a construction company is designing a database table to catalog the drawings and PDFs attached to the company's Claude projects. She needs to know which columns she can fill.

The answer is the `ProjectFile` object, which the Claude Compliance API's List project attachments endpoint (`GET /v1/compliance/apps/projects/{project_id}/attachments`) returns for each binary file. It has seven fields:

- `type`, set to `"project_file"`
- `id`, the file identifier, such as `claude_file_abcd`
- `created_at`, a creation timestamp in RFC 3339 format
- `filename`, the display name, such as `document.pdf`
- `md5`, a lowercase hex MD5
- `mime_type`, a string
- `size_bytes`, a number

Her `md5` and `size_bytes` columns should allow empty values, since both fields are null when nothing was recorded.